**First week with Claude Managed Agents, so forgive the basic question. Once a session exists, how do I send it something and watch what comes back? We have both Python and Go services.**

Both directions go through the session's events. Python and TypeScript have three beta methods: `client.beta.sessions.events.send` sends events to the session, `client.beta.sessions.events.stream` streams them, and `client.beta.sessions.events.list` lists them.

Your Go service uses these names under `client.Beta`:

```
Sessions.Events.List
Sessions.Events.Send
Sessions.Events.StreamEvents
```

The last one is easy to get wrong. Capitalizing Python's `stream` gives `Stream`, but the Go method is named `StreamEvents`. The SDK adds the required `managed-agents-2026-04-01` beta header to session calls automatically.